A marketing lead at a regional bakery chain switches between a browser on the office computer and an installed app on her laptop. She uses Claude on a Team plan and wants one spot where she can see what her team could add to Claude and look after what is already there.

That spot is the Plugins page in Claude. A claude.com changelog entry describes it as one page to find, add, and manage three kinds of additions: skills, connectors, and plugins. It is offered on the web and in the Claude desktop app, so she can use it from either machine. The changelog announced that Team plans were starting to get the page, and that Enterprise plans would follow in the coming weeks.